Of a 2.3-point total improvement from the lowest effort level to the highest (95% interval 1.3 to 3.3), 1.9 points (0.6 to 3.1) were already present at the middle level. Cost per research task climbed from $3.85 USD at `low` to $4.77 USD at `medium` and $6.10 USD at `high`, so the second step was the more expensive one. Anthropic measured this pattern for Claude Fable 5.1 on the 44 fully graded tasks of the DeepResearch Bench II benchmark.